Marcus has graduated and is studying for the licensing exam in the state where he plans to practice. He keeps missing questions in the same two subjects, and general practice sets spend too much of his time on material he already knows.

The bar-prep-questions skill in the Law Student plugin, listed in the Claude marketplace, addresses this. It gives bar prep questions in either MBE (Multistate Bar Examination) or essay form, targeted at the student's weak subjects and bar jurisdiction. The listing says it also tracks misses and comes back to patterns, so a mistake Marcus repeats is something the skill returns to. It is meant for use when the user says phrases such as "bar prep", "MBE questions" or "practice essay". Marcus could type "MBE questions" one day and "practice essay" the next.